**The Quora Ads Optimizer plugin has a "Verified" label. That means Anthropic confirmed who the developer is, right?**

That is correct. In the Claude marketplace, Verified is a developer tier, and plugins in that tier come from developers whose identity Anthropic has verified. Quora Ads Optimizer - Automations.app carries this tier, and its developer is Automations.app. The stated meaning of the label concerns the developer's identity. If you are browsing the marketplace by category, the plugin is filed under two of them, Marketing and APIs.